**The .worktreeinclude file in Claude Code**

`.worktreeinclude` is a file at the repo root that lists git-ignored files for Claude Code to copy into each worktree. A worktree is the independent file tree given to a parallel session. The file is useful for things like an environment variable file or a local config that you need in every worktree but don't want to commit to version control.